`setup.skip` is a value to record and then set to `false` when an Argo CD install of a Claude Enterprise MCP tunnel needs its tunnel domain or ID corrected. Before any editing, automated sync has to be turned off, since Argo CD would otherwise deploy every change immediately. The corrected domain or ID is meant to stay undeployed until the later deployment stage. Both preparations are specific to Argo CD.